Professional and concise is the voice chosen for the enterprise chatbot in Anthropic's example of keeping Claude in character. The example asks for it in plain words, with the system prompt line "Maintain a professional, concise tone". Before that line, the same system prompt tells Claude which character it is playing and for whom. The character is AcmeBot, introduced by the opening sentence "You are AcmeBot, the enterprise-grade AI assistant for AcmeTechCo."